A Skills request in the Anthropic Python SDK follows one pattern, shown in the Claude Cookbook Skills tutorial of October 14, 2025. Skills are packages of instructions, code and resources for specific tasks. The call goes to the beta Messages method and combines a `container` that names the skill, the code execution tool, and three beta flags. This example loads the Anthropic-managed `xlsx` skill for Excel files with the model `claude-sonnet-4-6`:

```python
response = client.beta.messages.create(
    model="claude-sonnet-4-6",
    max_tokens=4096,
    container={
        "skills": [
            {"type": "anthropic", "skill_id": "xlsx", "version": "latest"}
        ]
    },
    tools=[{"type": "code_execution_20250825", "name": "code_execution"}],
    messages=[{"role": "user", "content": "Create an Excel file..."}],
    betas=["code-execution-2025-08-25", "files-api-2025-04-14", "skills-2025-10-02"]
)
```